**Our owner switched a Claude project tag key to "Any value." I figured the old list was deleted and anything goes now, but one old value is still refused. Why?**

The list wasn't deleted. In the project tags beta of the Claude Admin API, a tag key that was switched from **Predefined values only** to **Any value** keeps its list of values. The API just doesn't return that list.

Values that are archived on the list stay refused after the switch, so check whether yours is one of them. Restoring an archived value is a task for an organization owner on the tags page in claude.ai, at `https://claude.ai/admin-settings/tags`.